**Updating a skill in the Claude Small Business plugin**

Skills in Claude's Small Business plugin (Pro, Max, Ultra, Team and Enterprise plans) can be updated at any time. A skill is a set of instructions for a specific task. After seeing what one produces, the user tells Claude what should be different, and Claude shows an updated version. The user must then save the plugin again. Repeated over time, these edits tailor the skills to how the business likes its work done and its outputs to come out.